Staying within the Sonnet and Haiku families leaves four choices for a Claude Managed Agents session whose agent must answer messages during tool calls. None of the four is tied to a single platform: Claude Platform on AWS, the Claude API, and Claude Models on Google Cloud (Anthropic managed) list them all for async tools, the beta feature behind that behavior. The Haiku choice is Claude Haiku 5.5, and the Sonnet choices are Claude Sonnet 5, Claude Sonnet 5.5, and Claude Sonnet 5.6.